**Opus 4.5 in Claude Code, November to December 2025**

Opus 4.5 arrived in Claude Code with version 2.0.51, released on November 24, 2025. That release also introduced Claude Code for Desktop, offered for download at https://claude.com/download, and it updated usage limits for Claude Code users to give them room to try the new model.

Access on the Pro plan came in two steps. At launch in 2.0.51, Pro users could purchase extra usage in order to use Opus 4.5 in Claude Code. Nine days later, version 2.0.58 (December 3, 2025) gave Pro users Opus 4.5 as part of their subscription.

Three later releases changed how a person chose a model, configured it and saw it credited.

Version 2.0.60 (December 6, 2025) added the model name to "Co-Authored-By" commit messages. Version 2.0.62 (December 9, 2025) followed with the `attribution` setting, which customized the bylines on commits and pull requests and deprecated the older `includeCoAuthoredBy` setting.

Changing models in the middle of writing a prompt became possible in 2.0.65 (December 11, 2025). The shortcut was alt+p on Linux and Windows and option+p on macOS.

Finally, 2.0.67 (December 12, 2025) turned thinking mode on by default for Opus 4.5 and moved the configuration of thinking mode to the `/config` command. The release named only Opus 4.5 for that default. The same version let users search `/permissions` rules by tool name with the `/` key, and made `/doctor` state the reason when the autoupdater was disabled.